A developer who has built and hosted a remote Model Context Protocol (MCP) server can't necessarily add it to their company's Claude organization. If the company is on a Team plan, an Owner or Primary Owner has to do it. An Enterprise plan allows those two roles plus one more group, namely anyone whose custom role includes Manage access to Libraries. These limits apply to adding custom connectors, while building and hosting them is open to everyone.